# What an interrupt does when workflow runs are open

A Claude Managed Agents (beta) session has a primary thread where its agent takes turns. With dynamic workflows, the agent can also start workflow runs, which carry out a workflow in threads of their own. The turn and the runs are separate things, and the `user.interrupt` event stops only the turn.

An interrupt sent without a `session_thread_id`, or with one that names the primary thread, halts the agent's turn and ends no run. Pointing the interrupt at one of a run's threads stops nothing at all. More generally, the client has no event that ends a run.

The state of the runs after an interrupt is uncertain. They might pause or they might go on running, and their events might not reveal which happened. A pause is not a safe place to leave a run, since its lifetime might keep passing and the run can end with `timeout_error`.

Control over the runs goes through the agent, by way of a `user.message`. A message asking the agent to stop its runs leads to runs that end with `result.type: "stopped"`. A message asking it to continue them resumes the work, and interrupted runs might be waiting for exactly that message.

A run that ends after the interrupt still emits `workflow_run.status_ended`. The agent normally takes a turn on the run's ending notice, but after an interrupt that turn might not come. The client can then prompt the agent with a `user.message` or read the run's `result` directly.